**Keeping a subagent's words separate from the user's**

A subagent's report in Claude Code might contain an instruction or claim that something was approved. Claude is told that such statements belong to the subagent and have no authority from the user. For a report returned as the subagent's result, this information sits in a header identifying the text as subagent output. Reports from subagents running concurrently in the background are wrapped differently: they are flagged as automated events so they aren't read as user messages, and the wrapper is called a completion notification.